**Q: My target company has no separate depreciation line on its income statement. I'm guessing the cash flow statement is where to get it?**

That's right. When depreciation and amortization (D&A) is embedded in COGS or SG&A, the SEC filings reference in Anthropic's 3-statement-model skill (model-builder plugin, anthropics/financial-services) says to pull it from the cash flow statement.

It handles other common filing variations too. If "Other" line items are material, check the notes for a breakdown. If there are restatements, use the restated figures and note that in the assumptions. If the fiscal year differs from the calendar year, label it with the fiscal year end, for example FYE Jan 2025.